Authenticating a container to the Claude API from a cluster you manage yourself can rely on an identity that Kubernetes already provides. Whether the cluster is k3s, OpenShift, kubeadm or another on-premise distribution, it can hand any pod a token in OIDC JWT (JSON Web Token) format that the cluster itself has signed. Kubernetes calls this a projected service account token. The Claude Platform feature that accepts such a token as proof of the pod's identity is Workload Identity Federation, abbreviated WIF.